**`Files.ReadWrite.All` and `Sites.ReadWrite.All`**

`Files.ReadWrite.All` is the write scope that lets Claude, through the local Microsoft 365 connector in Claude Desktop, create, update, rename, move, copy, and delete files and folders that the user can edit in OneDrive and SharePoint. It also allows making a sharing link for a file. Combined with `Sites.Read.All`, it lets Claude publish an HTML page on a SharePoint site and change the page later. `Sites.ReadWrite.All` covers something different: creating, updating, and deleting items in SharePoint lists.